To cut latency, a developer at an online grocery wants the OAuth authorization server to vet each inventory agent once, remember the approval, and skip the checks on later token requests. The agents come from a self-hosted Claude Managed Agents deployment.

That shortcut doesn't fit workload authorization grants, the signed JWTs that the deployment trades for access tokens. The deployment's users create agents, and they choose the MCP server, the scope, and the tenant (`aud_tenant`). For that reason the authorization server makes every check on each request.

Each time, it verifies the signature, `typ`, `aud`, `exp`, and `jti`. It confirms that `iss` and `agent_id` together name an agent that the operator listed. It also confirms that the agent can use the MCP server in `resource` and can have what `scope` requests, or the default when `scope` is absent.